Anthropic's Legal Productivity Plugin, made for in-house legal teams, automates five kinds of work: contract review, triage of non-disclosure agreements (NDAs), compliance workflows, legal briefings and templated responses. Each of these can be configured to an organization's specific playbook, meaning its standard negotiating positions and terms, and to the organization's risk tolerances.